A second-year student in a housing clinic has a client facing eviction and a broken heater. She can't tell whether her state covers this in a written law or only through court decisions, and she worries that an AI tool will pick one answer and sound sure of it.

The research-start skill in the legal-clinic plugin of Anthropic's claude-for-legal repository addresses this with a short rule: "Uncertainty is stated, not hidden." When Claude is unsure whether a source is relevant or current, the skill instructs it to add an `[UNCERTAIN: ...]` flag. The skill's own example fits her question:

```
[UNCERTAIN: whether [State] has a specific statute on this vs. common-law doctrine only — the search will tell you]
```

The skill produces unverified leads for the student to run down, so the flag marks a question that her own search has to settle.